**Q: What goes into and comes out of the search function in Claude's embeddings tool-search example, and how many results do I get if I don't specify?**

Five. The Python function in the Claude Cookbook recipe "Tool search with embeddings" has this signature:

```python
def search_tools(query: str, top_k: int = 5) -> list[dict[str, Any]]:
```

`query` is a natural-language description of the tool that is needed. `top_k` is the number of top tools to return, and it defaults to 5. The result is a list of the tool definitions most relevant to the query. Each item is a dictionary with the definition under `"tool"` and its score under `"similarity_score"`.

Pass `top_k` to change the count:

```python
test_results = search_tools("I need to check the weather", top_k=3)
for result in test_results:
    print(result["tool"]["name"], result["similarity_score"])
```